**Adding product rules without losing Claude Code's defaults**

A team building a Claude Code-like coding tool on the Claude Agent SDK may want its own coding standards, output format or domain context while keeping the tool guidance and safety rules of Claude Code's system prompt. The lowest-risk way to customize the prompt leaves all of that content intact and adds the team's instructions at the end. In both TypeScript and Python, this means selecting the `claude_code` preset for the system prompt and supplying the extra instructions with `append`.